MCP servers are the tool category in Claude Managed Agents (beta) that connects Claude to external tool providers. They sit alongside three other categories: Bash, file operations, and web search and fetch. MCP servers are part of the agent definition, together with the model, system prompt, tools and skills. That agent is created once and then referenced by ID across sessions.